A Claude Code self-hosted runner can set up a global git identity, Anthropic commit signing, and commit hooks that add a `Co-authored-by:` trailer during startup, but only when asked, because this setup is off by default. The same switch turns on git push negotiation, provided the runner has Claude Code v2.1.257 or later. In a self-hosted environment (public beta on the Team and Enterprise plans), ask for all of this by setting `SELF_HOSTED_RUNNER_CONFIGURE_GIT=1` or by passing `--configure-git`:

```bash
claude self-hosted-runner --environment-secret-file <path> --configure-git
```